Before a Poptin campaign goes out, a marketer may want to confirm that the sender is ready, apply personalization safely, send a test email, and schedule delivery only once explicit approval is given. Other campaign work includes comparing analytics across campaigns, designing an A/B test, or calling the documented REST API. The Claude marketplace listing for Email Campaigns - Automations.app, a plugin of AI agent skills, claims coverage of each of these seven tasks.